**Worked example: bringing Claude Code to two repositories**

A platform engineer wants Claude Code to run inside a dev container, an identical and isolated environment for every teammate, in two projects. The web service has no container configuration. The data tool already has a working one.

For the web service, she copies the `.devcontainer/` directory from the `anthropics/claude-code` repository into the project. The reference configuration is made of three files, and she goes through them in turn:

| File | What she finds there |
| - | - |
| `Dockerfile` | The base image, development tools and the Claude Code install |
| `devcontainer.json` | Volume mounts, `runArgs` capabilities, VS Code extensions and `containerEnv` |
| `init-firewall.sh` | The outbound traffic limits |

The service has its own toolchain, so she adjusts the `Dockerfile`. Team-wide environment variables belong in `containerEnv`, and she adds one there to stop Claude Code from auto-updating after install:

```json
"containerEnv": {
  "DISABLE_AUTOUPDATER": "1"
}
```

For the data tool, she copies nothing. She adds only the Claude Code Dev Container Feature to the existing setup. That route requires none of the three reference files, which exist to show one possible combination. The feature always installs the latest Claude Code release; pinning a version would mean installing from the Dockerfile with `npm install -g @anthropic-ai/claude-code@X.Y.Z` instead and setting `DISABLE_AUTOUPDATER` to `1`.

Organization policy is the last question. A managed settings file copied in by a Dockerfile can be altered by anyone with write access to the repository. She wants the policy kept elsewhere, so she uses server-managed settings, which deliver Claude Code's managed policy from the claude.ai admin console.